**Lookup guide: which nested blocks in `anthropic_beta_deployments` have attributes?**

The `anthropic_beta_deployments` data source in the Anthropic Terraform provider (public beta) returns Claude Managed Agents deployments as a read-only `items` list. Some nested blocks end in String values, and others have no documented attributes.

**To read the words of an initial user message,** go to `items.initial_events.user_message.content.text`. This block has exactly one read-only attribute, a String called `text`, containing the text content.

**To read an encoded image or its format,** go to `items.initial_events.user_message.content.image.source.base64`. The String `data` is the Base64-encoded image data. The String `media_type` is the image's MIME type, such as "image/png", "image/jpeg", "image/gif" or "image/webp". Both are read-only.

**To look for an archived error behind a pause,** check the five attributes under `items.paused_reason.error.error` that end in `_archived_error`. They are `agent_archived_error`, `environment_archived_error`, `memory_store_archived_error`, `vault_archived_error` and `workspace_archived_error`.

**To look for a not-found error,** check the five attributes at the same path that end in `_not_found_error`. These are `environment_not_found_error`, `file_not_found_error`, `session_resource_not_found_error`, `skill_not_found_error` and `vault_not_found_error`.

**To read details from inside an error type,** note that the schema documentation offers none. The nested schemas for the error types under `items.paused_reason.error.error`, including `agent_archived_error`, `mcp_egress_blocked_error` and `unknown_error`, list no attributes of their own. This differs from the text and `base64` blocks above, which each document their String attributes.